Marguerite manages growth for a language-learning app and has a board meeting tomorrow. She needs last month's signup count, and she also wants some confidence in it: whether the table is up to date, what it contains, and where its rows originate.

The Data Engineering plugin in the Claude plugin marketplace lets users query their data warehouse in natural language to answer business questions. Marguerite can ask "How many active users signed up last month?" in those words. The plugin also profiles tables and checks data freshness, which a command like "Profile the customers table and check freshness" requests together. For the question of origin, it traces lineage across pipelines in either direction. Upstream lineage shows what feeds a table, and downstream lineage shows what the table feeds, so she would ask for the upstream trace to see where her figure comes from.